# Code review: handling the Claude API's Delete User Profile response

A teammate submitted this Python function. It receives the JSON body of a 200 response from the Claude API's Delete User Profile endpoint, already parsed into a dictionary, and logs which user profile was removed.

```python
def log_deleted_profile(body):
    if body["type"] == "deleted":
        print("Deleted", body["id"])
```

For reference, a successful response has this shape:

```json
{
  "id": "uprof_011CZkZCu8hGbp5mYRQgUmz9",
  "type": "user_profile_deleted",
  "user_profile_id": "uprof_011CZkZCu8hGbp5mYRQgUmz9"
}
```

This is a `DeletedUserProfile` object, made up of the fields `type`, `user_profile_id` and `id`.

**Comment 1, blocking: the type check never matches.** In a `DeletedUserProfile`, `type` is always the string `"user_profile_deleted"`. Comparing it with `"deleted"` is false on every successful delete, so the function prints nothing.

**Comment 2, please change: `id` is deprecated.** The replacement is `user_profile_id`, the identifier of the deleted profile, which starts with `uprof_`. The two fields always hold the same value, as the sample body shows, so switching fields leaves the logged text unchanged and moves the code off the deprecated name.

The revised function fixes both points:

```python
def log_deleted_profile(body):
    if body["type"] == "user_profile_deleted":
        print("Deleted", body["user_profile_id"])
```

Given the sample body, it prints `Deleted uprof_011CZkZCu8hGbp5mYRQgUmz9`.